A legal team that works on both the sales side and the purchasing side can hold separate positions for each when Claude checks vendor agreements, NDAs (non-disclosure agreements), and SaaS subscriptions against a playbook the team has taught it. The same tool follows renewals, sends escalations along, and restates findings for business stakeholders. Anthropic's guide to Claude for the legal industry assigns this work to the Commercial Legal plugin.